Under Claude Platform's data handling statuses, mid-conversation system messages are marked Eligible twice: once for HIPAA and once for zero data retention (ZDR). The feature consists of `role: "system"` entries appended to `messages` in the Claude Messages API, so that an instruction takes effect from that point in the conversation. The two statuses are not worded identically. The ZDR status comes with the condition that restrictions apply to Covered Models, while the HIPAA status is given simply as Eligible.